An e-learning platform on AWS shows lesson text as Claude writes it and wants to continue lessons that stop early. Its developer is choosing between two Bedrock APIs and worries that one choice means giving up live output.

Resumable Messages, which continues a stopped turn with a resumption token, settles the choice. On Amazon Bedrock (`bedrock-runtime`) it works through the InvokeModel API only, and the Converse API doesn't support it. InvokeModel can be used with or without streaming, so the live display stays.

Two conditions apply before building. The feature is in beta on Amazon Bedrock, so requests send the beta header `resumption-2026-10-08` in the way Bedrock accepts beta features. It is also unavailable in AWS GovCloud, which holds for Amazon Bedrock generally as well as for `bedrock-runtime`.